**Reference entry: Claude's industry solutions**

Anthropic groups specialized resources and connectors for particular sectors into industry solutions. A connector is an integration that links Claude to an outside tool or data source. Four solutions are described here.

**Claude for Financial Services** supplies workflows, prompting strategies and skills (reusable instruction sets that teach Claude specialized workflows and domain expertise). Its market data connectors cover FactSet, S&P Global, Moody's, Morningstar, PitchBook, LSEG, Aiera and Daloopa.

**Claude for Life Sciences** provides connectors for six tools: BioRender, PubMed, Benchling, Synapse.org, 10x Genomics and Scholar Gateway.

**Claude for Education** includes Canvas LTI integration and FERPA-compliant data controls, along with an admin deployment guide and end-user FAQs.

**Claude for Nonprofits** provides connectors for Benevity, Blackbaud and Candid.

The same information can be looked up from the tool's name:

| Tool | Solution |
|---|---|
| Aiera, Daloopa, FactSet, LSEG | Claude for Financial Services |
| Moody's, Morningstar, PitchBook, S&P Global | Claude for Financial Services |
| 10x Genomics, Benchling, BioRender | Claude for Life Sciences |
| PubMed, Scholar Gateway, Synapse.org | Claude for Life Sciences |
| Canvas (through LTI) | Claude for Education |
| Benevity, Blackbaud, Candid | Claude for Nonprofits |

Benchling and Benevity have similar names and belong to different solutions: Benchling is a Life Sciences connector, and Benevity is a Nonprofits connector.